A solo founder asks Claude Code to compare models on her evaluation and wonders which decisions she will have to make before the runs begin. The eval-audit-and-sweep skill, from the "Picking the Right Model" workshop at Code with Claude, tells Claude to confirm two things with her: which models she can access, and how many trials to average. All three model families (Haiku, Sonnet and Opus) are pre-selected by default, and one is dropped only if she lacks API access to it. Claude is not to ask her to prune the grid of model and parameter combinations. If the access check leaves a single model, Claude is to flag this before launching: the sweep will rank parameter settings within that model, but it will not produce a cross-model comparison.